Claude Md Composer, a Claude marketplace plugin for auditing, composing, and refactoring CLAUDE.md files, keeps those memory files organized across a 4-level hierarchy. Its listing writes the order as enterprise → project → user → local. Enterprise comes first in that sequence, followed by project, then user, with local as the fourth and last level named.